**Dropped a response that `max_tokens` truncated. Now job B's result is in, but the last `user` message only has blocks for job A and a wait answer. Where does B go?**

Put it in that same message. When you leave a Claude response out of `messages`, whether it was empty or `max_tokens` cut it off in the middle of a tool call, the `user` message that you sent last is still the end of the conversation, so new async results belong there.

That message has no block for job B's call, so just add B's result, whether it's running or final. Leave the other blocks untouched. The wait call's answer stays as well, even beside a new result, because it says how that wait ended.